**Will the Claude revocation endpoint tell me if I sent a bad connection ID?**

*I'd like to log "not found" separately from "already gone".*

It doesn't distinguish them. In Claude Platform OAuth (beta), `https://auth.claude.com/v1/oauth/revoke` answers HTTP 200 and lists the connections that your request ended:

```json
{
  "revoked_connection_ids": ["ocon_01HV9Z"]
}
```

An empty list can mean three things, and the response gives no indication of which:

1. The token or ID is unknown, or it belongs to a different app.
2. The connection had ended already.
3. The request ended a token without ending any connection.

Your logs can record which IDs were ended, or that none were, but the reason for an empty result isn't available from this response.